Six values are available when an organization picks a costing method for cost basis calculation: `FIFO`, `FIFO_IMPAIRMENT`, `LIFO`, `AVG`, `MAX_GAINS` and `MAX_LOSSES`. Together they make up the `CostBasisStrategy` enum in the TRES Finance GraphQL operations. The list is given in tres-cost-basis, the skill in the TRES Finance plugin for Claude Code that views and changes the strategy.